**`session.tags` in a remote session transcript response**

`session.tags` gives the current tags of one remote session in the Claude Compliance API for Claude Enterprise. It appears in the response of the messages endpoint, inside the `session` object. That object always has `claude_project_id` set to `null`, so it can't show project membership. When `tags` is `{}`, check `GET /v1/compliance/apps/sessions/remote` to learn whether the session is in a project.

```bash
curl --fail-with-body -sS \
  "https://api.anthropic.com/v1/compliance/apps/sessions/remote/cse_01WpQrStUvXyZaBcDeFgHjK6/messages" \
  -H "x-api-key: $ANTHROPIC_COMPLIANCE_ACCESS_KEY" \
  -H "anthropic-version: 2026-10-21"
```